**Sensitivity ranges in the Task 3 valuation workflow**

Task 3 (Valuation Analysis) of the initiating-coverage skill in anthropics/financial-services specifies how widely a discounted cash flow (DCF) sensitivity analysis should range. The workflow calls the following ranges realistic: ±200-300 basis points for WACC, the weighted average cost of capital, and ±100 basis points for terminal growth. A basis point is one hundredth of a percentage point. The task's success criteria add a requirement on format, asking for comprehensive DCF sensitivity analysis in 2-way tables.